**What goes into the appointment letter that the legal-clinic plugin's client-letter skill uses?**

The appointment confirmation template in the `client-letter` skill, from anthropics/claude-for-legal, opens by confirming the client's appointment with the clinic and then lists the practical details. It has fields for the date, the time and the place, which can be an address, a room or "by phone at [number]". A "With" field names the student the client will meet. A "Please bring" field lists the documents needed, taken from case notes or left as a prompt for the student to fill. On rescheduling, the template says: "If you need to reschedule, call us at [clinic phone] at least 24 hours before."